Only one response value lets a platform treat its customer as approved for zero data retention (ZDR) on the Claude API. When such a customer, called an end customer, has applied to Anthropic, the platform keeps their requests in its 30-day retention workspace as long as the status is missing or is anything except `active`. An approved customer's retrieved user profile contains:

```json
{"programs": {"efs": {"features": {"data_retention_exemption": {"status": "active"}}}}}
```

The full path to the value is `programs.efs.features.data_retention_exemption.status`.